While reviewing a pull request, a tech lead sees that a new teammate listed two tool names in the team's Claude Code settings with a comma between them. Everyone else on the team uses a vertical bar. She wonders whether the teammate's formatter will run at all, or whether she needs to request a change.

No change is needed. The value in question is a hook matcher, the field that limits which occurrences of an event trigger a Claude Code hook (a shell command run automatically at a lifecycle point). In a matcher, a comma separates alternatives the same way a pipe does. These two lines are equivalent:

```json
"matcher": "Edit|Write"
```

```json
"matcher": "Edit, Write"
```

On a `PostToolUse` hook, either form fires when Claude uses the `Edit` tool or the `Write` tool, and neither fires for `Bash` or `Read`.